A backend developer named Ingrid has finished a document-summarising service. It needs the company's shared language model proxy, the image registry and a database. All three already exist in her company's Ankra organisation, and she does not want to build duplicates.

The skill that fits is `ankra-app-integrations`, part of the Ankra plugin for Claude. It connects an application to services and secrets that already exist in an Ankra organisation. The examples it names include an LLM gateway such as LiteLLM or vLLM, a container registry such as Harbor, a database and an object store.

Ingrid's three needs map onto that list: the proxy is an LLM gateway, the registry is a container registry, and the database is named directly. The skill applies to her case because these services and their secrets are already present in the organisation.